`evaluated_permission` on a Claude Managed Agents `agent.custom_tool_use` event tells the application whether it may proceed with the requested custom tool call. Application code, such as a PHP client using the SDK's `$client->beta->sessions` methods, checks this value before executing anything. With `ask`, the call has to be confirmed first and the tool runs only afterward. With `deny`, the tool is never run, and no `user.custom_tool_result` answer is sent for that call.